**Q: On the CopilotKit finance assistant server, I take it `ANTHROPIC_AGENT_ID` overrides whatever is in `claude-lock.json`, so I can set just that one to swap agents?**

That won't work, for two reasons. The ID variables count only when the lockfile `claude-lock.json` is absent, so they do not override it. They also come as a set of three: `ANTHROPIC_ENVIRONMENT_ID`, `ANTHROPIC_AGENT_ID` and `ANTHROPIC_AGENT_VERSION`, the last being an integer. Setting only some of them is a boot error.

They exist for platforms without a persistent disk. The server of this Claude Managed Agents quickstart prints the agent ID, version and environment ID at startup, and the same values are in `claude-lock.json`, ready to paste into a deployment platform's env config.